The design note for a used-car appraisal app contains one shaky line: "Our pricing tool returns the auction listing's link, so the agent has seen it and can open it." A reviewer flags the assumption before launch.

The reviewer is right for this stack, which is Claude Managed Agents (in beta, header `managed-agents-2026-04-01`) with async tools and web fetch. Web fetch works with async tools, but a URL in a custom tool's result might not count as a URL that appeared in the session. Returning the link from the pricing tool is thus no guarantee, and a design can't depend on it.

The corrected note says that whenever the agent must fetch a listing, the app first checks that the URL is one it expects, and then sends it in a `user.message`.